The Primary Owner of a Claude Team or Enterprise organization exports data differently from other members. Their personal settings don't show the "Export data" button. Instead, the Primary Owner goes to Organization settings > Data and privacy, where the export covers the whole organization's data. Other members use the personal button in Settings > Privacy once an owner allows member exports.